**Fetching an external key config with AWS credentials**

A team that authenticates with an AWS access key, secret key and session token can read one of its organization's CMEK external key configs with a SigV4-signed curl command. The signing string is `aws:amz:$AWS_REGION:aws-external-anthropic`, and the region appears in the hostname as well.

```bash
curl https://aws-external-anthropic.$AWS_REGION.api.aws/v1/organizations/external_keys/$EXTERNAL_KEY_ID \
    -H 'anthropic-version: 2026-10-21' \
    --aws-sigv4 "aws:amz:$AWS_REGION:aws-external-anthropic" \
    --user "$AWS_ACCESS_KEY_ID:$AWS_SECRET_ACCESS_KEY" \
    -H "x-amz-security-token: $AWS_SESSION_TOKEN" \
    -H "anthropic-workspace-id: $ANTHROPIC_AWS_WORKSPACE_ID"
```

This form is the Claude Platform on AWS version of Get External Key, a beta organization endpoint.